Records that clients wrote after the backup disappear from a restored self-hosted Claude Managed Agents deployment, yet they still exist in a second database until you delete it. That deletion is permanent and should wait until nobody needs the records. When that time comes, Docker Compose users run this from the old Compose directory:

```bash
docker compose exec -T postgres sh -c 'psql -U "$POSTGRES_USER" -d postgres -c "DROP DATABASE ${POSTGRES_DB}_upgraded"'
```

Kubernetes users connect to the `postgres` database as a database administrator and run `DROP DATABASE <database>_upgraded;`. On both platforms the target is the `_upgraded` database.